**Worked example: building a lead list with the Apollo plugin**

Suppose a salesperson working in Cowork wants a list of finance leaders to approach. The Apollo plugin from the Claude plugin marketplace is a one-click MCP (Model Context Protocol) server integration with Apollo.io, available for both Cowork and Claude Code, and prospecting is one of its four uses alongside enriching leads, loading outreach sequences and querying sales analytics.

The plugin is driven by plain-language requests. For prospecting, the user writes out an ICP, or ideal customer profile, in plain English. The example prompt in the plugin's listing reads:

"Find me 20 CFOs at Series B fintech companies in the US with over 200 employees."

That one sentence names a role, a count, a funding stage, an industry, a country and a company size. The ICP-driven prospecting skill then works through these steps:

1. Apollo searches for companies that match the description.
2. It bulk-enriches firmographic data, which is data about the companies themselves.
3. It finds the decision-makers.
4. It returns a ranked lead table with ICP fit scores.

The other skills are invoked in the same conversational way. To look up a single person, the listing's sample request is "Who is the CEO of Figma?", which calls on contact enrichment. To move people into outreach, its sample is "Find and enroll decision-makers at my top 10 target accounts into my Q1 outbound sequence.", which calls on sequence loading.